**Amendment 10: a shared `_repr` helper**

`_repr` is the function that Translation A, the rulebook-guided TypeScript port of toml 0.10.2's `encoder.py`, invented to emulate Python's `%r` formatting. Amendment 10 of the run1-toml difference report, in Anthropic's code-migration-kit-with-claude-code repository, proposed canonizing it as a shared, test-vectored helper with quote-selection rules and an escape table. Its fixture set would be the control-character vectors the report had verified, such as:

```
_dump_str('a\x01b') → "ax01b"
```

The aim was that fan-out files would not re-derive CPython repr semantics independently.